# Five mistaken beliefs about async tools

Each belief below is false for Claude Managed Agents sessions with async tools (beta, header `managed-agents-2026-04-01`), in which the agent starts scripts that make tool calls.

**"Two calls that edit one file run one after the other."** Calls can run at the same time even when they change the same files.

**"Two calls started together will overlap."** The API makes no guarantee that any two calls overlap, so neither order nor parallelism can be assumed. In a self-hosted sandbox, several `bash` calls can be open at once, and the worker determines which shell runs each.

**"An interrupt stops background work."** In a cloud environment, a process that a call leaves in the background can outlive both an interrupt and the call's timeout. It doesn't hold the thread in `running`. It isn't permanent either: it can stop after the sandbox receives no calls for a few minutes, even with a script still open.

**"Leaving `requires_action` means that every waiting call was answered."** Answering the last call that waits on you does move the thread to `running`, but so can a single answer while others are pending, an accepted message, a message from inside the session, or an update that removes a waiting call's tool. The thread may then return to idle without any response from the agent.

**"After starting scripts, the agent waits until they finish."** The agent does wait after a response that only starts scripts or uses no tool, but a script ending is just one way out. Script output or an arriving message also ends the wait, and a call becoming an MCP Task can too. No wait occurs at all if a response that starts scripts is cut off or a script fails to start; the agent continues immediately.